**Clearing `v1alpha1` from the resource types before GKE 1.37.2-gke.1325000**

A GKE 1.37.2-gke.1325000 cluster turns away every new Claude Managed Agents sandbox if an Agent Sandbox resource type still lists `v1alpha1` as a stored version, because GKE is unable to update that type. Kubernetes leaves the entry in place until someone removes it. Removal is cluster-wide, so it is done a single time by a cluster administrator, and only once all objects of the four types are stored as `v1beta1`; Kubernetes does not verify that. The command patches `status.storedVersions` on each type:

```sh
for type in sandboxes.agents.x-k8s.io sandboxclaims.extensions.agents.x-k8s.io sandboxtemplates.extensions.agents.x-k8s.io sandboxwarmpools.extensions.agents.x-k8s.io; do
  kubectl patch crd "$type" --subresource=status --type=merge -p '{"status":{"storedVersions":["v1beta1"]}}'
done
```